**Letting many Claude requests share one cached entry**

For a series of Claude API calls to read the same stored prefix, the prefix has to be written at a point they all have in common. Writes in prompt caching occur only where a block is marked, so the mark goes on the end of the static material, for instance the final paragraph of a product catalog that precedes each shopper's question. That lone `cache_control` marker is a cache breakpoint, and in most cases a prompt needs no others.